**Q: How does the commerce-builder scaffold model sizes, colors, and sold-out variants?**

A: With `/scaffold-commerce-agent` (commerce-builder plugin, anthropics/commerce-agents), the backend's `get_product_details`, and likewise `get_listing`, returns a product family. The family carries `options` and its `variants`, and each variant has `option_values` and `variant_of`. The mapping from your platform's model follows the table in the repo's `docs/backends.md`, and the method's docstring states which platform object became which shape and which id a one-variant product carries.

For a variant that is out of stock, `add_to_cart` raises `Unavailable` and names the in-stock siblings from the same family. A family past the size limit is split by its leading option.